**Q: I spend most of my day in Claude but keep opening Workday for small things. Is there a way to handle those without leaving Claude?**

Yes. Sana from Workday is a plugin listed in the Claude marketplace, and its listing says it lets you use Sana in Claude to get answers and take action in Workday without switching tools. That covers both asking questions and doing things in Workday. One condition applies: the plugin's capabilities depend on your organization's entitlements and configuration. What you can do through Sana from Workday is therefore set by what your employer is entitled to and how it has configured things, so it may differ from one organization to another.